How should a script react when someone sets a size limit to "big", or to zero? Mei, a data analyst writing her first Claude Code plugin, needs the limit to be a sensible whole number.

The plugin-dev toolkit's plugin-settings parsing guide (anthropics/claude-plugins-official) checks a numeric field in two steps. First a regular expression, `^[0-9]+$`, confirms the value is a number. Then `-lt` and `-gt` comparisons confirm it falls within range; the guide's example allows `max_size` from 1 to 10000000. Either failure prints an error to stderr and exits with status 1. `FRONTMATTER` is the YAML block extracted from between the `---` lines of `.claude/plugin-name.local.md`.

```bash
MAX_SIZE=$(echo "$FRONTMATTER" | grep '^max_size:' | sed 's/max_size: *//')

if ! [[ "$MAX_SIZE" =~ ^[0-9]+$ ]]; then
  echo "max_size must be a number" >&2
  exit 1
fi

if [[ $MAX_SIZE -lt 1 ]] || [[ $MAX_SIZE -gt 10000000 ]]; then
  echo "max_size out of range (1-10000000)" >&2
  exit 1
fi
```